**Q: My `AGENTS.md` has an `@` import pointing outside the working directory. I suspect Claude Code skips it unless external imports were already approved. Correct?**

Correct. Under Claude Code's agents-md mod, such an import is honoured only once the approval that the engine asks for a `CLAUDE.md`'s external imports has been given. Without that approval the import is left out, just as it would be in a `CLAUDE.md`. The difference lies in the prompt: the approval dialog itself is raised for `CLAUDE.md` imports alone, so an external import in `AGENTS.md` does not bring it up. This applies in the two modes that load `AGENTS.md`, the default `claude-md-or-agents-md` and `claude-md-and-agents-md`.